**Our tester got asked for a spend cap while approving our Linked billing app. I didn't put anything about caps in the authorization request. Is something misconfigured?**

That prompt is expected. In Linked billing, a Claude Platform OAuth beta, the person who approves must also set a spend cap for your app for as long as the app isn't live. On the approval page at `auth.claude.com`, your tester signs in to Claude if needed, selects the organization to link, sets the cap, and approves.

A second rule applies before the app is live: only people on its **Test users** list can link it. For a test customer, add the Claude email address of someone with the Admin or Billing role in that organization.